**What to bring from Azure before opening Claude's encryption key settings**

Once the Azure Key Vault work for a customer-managed encryption key (CMEK) is finished, setup moves to the Claude Console (Claude Platform) or claude.ai (Claude Enterprise). Collect three pieces of information before that move: the address of the vault, the name of the key inside it, and the identifier of your tenant. Whoever adds the key in Claude needs all three, entered as the vault URI, the key name and the tenant ID.